**`.claude-button path` and the button's border**

`.claude-button path` is the CSS rule that colors the logo on the Claude button in Claude Platform OAuth (beta). It fills the shape with `#D97757` and removes any stroke, on the light and the dark button alike.

```css
.claude-button path {
  fill: #D97757;
  stroke: none;
}
```

The border does depend on the version. It's a solid line 1 pixel wide, colored `#87867F` on the light button and `#73726C` on the dark one.